A site reliability engineer is about to paste two secrets into his Claude Code settings file: an API credential, and a bearer token for the OTLP (OpenTelemetry) endpoint that rotates regularly. Storing them beside his other environment variables looks convenient.

The `env` setting is the wrong home for both. Its values sit in the settings file as plain text, and they reach every subprocess Claude Code starts, not just the part that needs them.

Claude Code has a dedicated setting for each case. API credentials go through `apiKeyHelper`. An OTLP bearer token that rotates goes through `otelHeadersHelper`. He can keep `env` for ordinary values like this one:

```json
{
  "env": {
    "DISABLE_AUTO_COMPACT": "1"
  }
}
```